**Session (Claude Managed Agents API)**

A session in Claude Managed Agents is one run of an agent. Its sandbox is provisioned when the session is created, and work starts on the first event. `POST /v1/sessions` takes `agent`, `environment_id` and `title`, plus optional `vault_ids` and `resources`; a resource is a `memory_store`, `file` or `github_repository`. A string `agent` uses the latest version. Here `$BASE` is `https://api.anthropic.com/v1` and `H` holds the API headers.

```bash
curl -sS --fail-with-body "$BASE/sessions" "${H[@]}" -d '{
  "agent": "'$AGENT_ID'",
  "environment_id": "'$ENV_ID'",
  "title": "first run",
  "vault_ids": [],
  "resources": []
}'
```

To pin a version, pass `"agent": {"type":"agent","id":"...","version":1}`.